**Intake form, with guidance: asking for an Enterprise Admin API key**

Teams whose programs manage or report on our Claude Enterprise organization fill in this form. A scope is a permission attached to the key, and the answers below decide who can issue the key and what must happen first.

**Field 1. Every scope that the program needs.** Be exhaustive. A key keeps the scopes it was created with, and none can be added afterward. If one is missing, the call to the endpoint that needs it fails with `403 Forbidden`, and the error message tells you which scopes that endpoint accepts.

**Field 2. Does the list contain Compliance API scopes?** If yes, confirm that the Compliance API is already enabled. Enabling it comes before creating the key.

**Field 3. Does the list contain `read:analytics`?** If yes, confirm that access to the Claude Enterprise Analytics API has been obtained. This also comes before creating the key.

**Field 4. The name used in a vendor's setup guide, if any.** A Compliance Access Key is an Enterprise Admin API key with only Compliance API scopes. An Analytics API key is an Enterprise Admin API key with only `read:analytics`. Both are requested on this form.

**Routing (completed by the reviewer).**

| Scopes in Field 1 | Who can create the key |
| --- | --- |
| Only Compliance API scopes, for the owner's own organization | Organization owner or primary owner |
| Any list with another scope, such as `read:analytics` | Primary owner |

A request that mixes a Compliance API scope with `read:analytics` goes to the primary owner, because an organization owner can't select the second one.